**Running several graded goals in one session**

Work that needs more than one rubric-checked goal can stay in a single Claude Managed Agents (beta) session, as long as the goals run in sequence. Two grade-and-revise loops cannot be active together. Wait for the current loop to end, which a `span.outcome_evaluation_end` event signals with a terminal result such as `satisfied`; the session then returns to ordinary conversation. To chain the next goal, send a new `user.define_outcome` event, which starts another Outcomes loop.